The Claude Opus 5.6 migration guide lists changes and a checklist for each starting model, chosen under **Migrating from**. Claude Opus 4.1 is the selection for any Opus model that came before Claude Opus 4.1. A Sonnet model before Claude Sonnet 5 takes an extra stage, in which the developer first follows the Claude Sonnet migration guide.